**Q: I'm new on the help desk, and someone asked me for a one-time code so they can log out of Zscaler Client Connector. All I have is their email address. Can the Zscaler plugin for Claude help, or do I need more than that to start?**

An email address is enough to begin. The plugin's `zcc-generate-logout-otp` skill generates a One-Time Logout Password (OTP) for a user of Zscaler Client Connector (ZCC). It starts from a user identifier, which can be either an email or a device name. From there it walks the admin through device lookup, then confirmation, then OTP retrieval, so the confirmation step comes before the password is retrieved.